**Provider-specific IDs for a pinned Opus version**

The ID that fixes Claude Code on Opus 4.8 differs by provider. Amazon Bedrock takes `us.anthropic.claude-opus-4-8`, while Microsoft Foundry and Google Cloud's Agent Platform take `claude-opus-4-8`. Either value goes into the environment variable `ANTHROPIC_DEFAULT_OPUS_MODEL`:

```bash
export ANTHROPIC_DEFAULT_OPUS_MODEL='claude-opus-4-8'               # Foundry, Agent Platform
export ANTHROPIC_DEFAULT_OPUS_MODEL='us.anthropic.claude-opus-4-8'  # Bedrock
```

Use only the line for your provider. To fix a Sonnet, Haiku or Fable version the same way, set `ANTHROPIC_DEFAULT_SONNET_MODEL`, `ANTHROPIC_DEFAULT_HAIKU_MODEL` or `ANTHROPIC_DEFAULT_FABLE_MODEL`.